Nadia set her coding agent to run the entire test suite after every file edit and to pause for her sign-off on certain changes. Her sessions now crawl, and several sit waiting for her at once.

Anthropic's AI-native SDLC playbook advises against both setups for hooks, the deterministic checks that fire on Claude's actions. A hook runs on every action it matches, so during the build it should be quick and limited to the file that changed. Heavier work, including the full test suite, should move to the commit or the PR.

Hooks that ask a person for approval belong elsewhere too, among the gates in the playbook's Stage 5: Deploy. The reason is that an approval prompt in the middle of the build puts a human back on the critical path of every session running in parallel.